**Keyboard controls for the Claude Code diff dialog?**

The diff dialog is the block that `/diff` opens above the prompt in Claude Code's classic renderer. Its keys are:

- **Up / Down** select a file in the list.
- **Enter** opens the diff of the selected file. Scroll it with Up and Down, or with PageUp and PageDown.
- **Esc** takes you from a file's diff back to the list. Pressed on the list, it closes the dialog.
- **Tab** moves focus to the `source` picker, which appears once Claude has edited files. There, use Up and Down to choose `Current` (the working tree) or a turn view such as `T1` (one prompt's edits), and press Enter.

From inside a diff, closing the dialog therefore takes two presses of Esc.